**Three ways to pass a file to `client.files.upload()` in Python**

To send an inventory export to Claude Platform, a warehouse dashboard builds the text in memory, saves it to a temporary folder, uploads it and deletes it again. The developer assumed that an upload needs a path on disk.

It doesn't. File upload parameters in the Anthropic Python SDK accept a `PathLike` object such as `pathlib.Path`, a tuple of `(filename, content, content_type)`, or a `BinaryIO` file-like object:

```python
from pathlib import Path
from anthropic import Anthropic

client = Anthropic()

# Tuple: bytes already in memory
client.files.upload(file=("inventory.txt", b"pallets: 40", "text/plain"))

# PathLike: a file on disk
client.files.upload(file=Path("/path/to/file"))

# BinaryIO: an open binary file
with open("/path/to/file", "rb") as f:
    client.files.upload(file=f)
```

For the dashboard, the tuple removes the temporary file. The order is fixed: filename first, then the content, then the content type.